"06 — Post-parity burndown", a prompt in Anthropic's Claude Code Migration Kit, includes a human checkpoint. Claude must stop and show the user two things: the classification table, which sorts each `BUG(port)`, `TODO(port)` and `PERF(port)` marker into fix now or document and close, and the per-fix parity results. The prompt, written in the user's voice, states the condition plainly: "nothing merges until I sign off."